**Handoff memo: who does what for Claude API federation with AWS STS**

To: AWS account administrator; Anthropic organization administrator

Our report-generation Lambda function will authenticate to the Claude API with Workload Identity Federation, which exchanges an AWS-signed OIDC token obtained from the STS `GetWebIdentityToken` API. The work splits between the two of you, and the AWS part comes first.

**For the AWS administrator.** There are three tasks:

1. Turn on outbound web identity federation for the AWS account.
2. Give the function's IAM role the `sts:GetWebIdentityToken` permission.
3. Look up the account's STS issuer URL and pass it on so that it can be registered with Anthropic.

The second task needs only this policy, which permits a single action on all resources. Attach it to the role the function runs as. An EC2 instance or ECS task would get the same policy on its own role.

```json
{
  "Version": "2012-10-17",
  "Statement": [
    {
      "Effect": "Allow",
      "Action": ["sts:GetWebIdentityToken"],
      "Resource": "*"
    }
  ]
}
```

The third task depends on the first. After federation is enabled, **IAM > Account settings** displays a **Get Token Issuer URL** field. If you prefer a terminal, this Python (boto3) one-liner retrieves it:

```bash
python3 -c "import boto3; print(boto3.client('iam').get_outbound_web_identity_federation_info())"
```

Please send over that URL along with the role's ARN.

**For the Anthropic administrator.** You will create a federation issuer (from the URL), a service account, and a federation rule (matching the role ARN). Confirm beforehand that you hold permission to create all three in the Claude Console for our organization. Use the Console wizard or the Admin API as you prefer, since the values to supply do not change between them.